**Attributing exported activity to a user**

Activity that Claude Desktop on third-party (3P) exports to an organization's OpenTelemetry collector can be attributed to a user, and the attributes that make this possible never travel with Anthropic-bound telemetry. The crash reports and product analytics that Anthropic gets do not carry them. This behavior is known as user attribution, and the attributes to look for in the collector are `enduser.id` and `process.owner`.